Priya runs a cell biology bench and has watched colleagues pick up AI tools through scattered videos and tips overheard in the hallway. She wants something ordered, with a known time cost, that she can fit around a week of experiments.

Claude Academy offers AI Fluency for Scientists, a course currently in beta. It is a structured program that teaches scientists how to approach their work in an AI-fluent way. The course has 40 lessons and takes about 3 hours in total, so Priya could finish it in a few evenings or spread it over several days.

She should know one limit before she starts: AI Fluency for Scientists awards no completion badge. If her department asks for a badge as proof of training, this course will not supply one.